**Q: For Zoom Tasks collaborators I assumed the scopes follow one pattern, so write, read and delete all end in `collaborators`. Correct?**

A: That assumption doesn't hold, because the three names are built differently. In the granular OAuth scopes reference of the partner-built Zoom plugin for Claude (anthropics/knowledge-work-plugins), adding collaborators to a task uses the plural `tasks:write:collaborators`. Removing a collaborator from a task uses the singular `tasks:delete:collaborator`. Getting a task's collaborators adds a `list_` prefix and uses `tasks:read:list_collaborators`. Each also has an admin form:

```
tasks:write:collaborators:admin
tasks:delete:collaborator:admin
tasks:read:list_collaborators:admin
```

The delete scope is the one without a trailing "s".